**`view /memories` before anything is stored**

`view` of `/memories` on an empty store is a valid first call to the Claude API memory tool, and a handler should not treat it as an error. `BetaLocalFilesystemMemoryTool`, the local-filesystem handler in the Python and TypeScript SDKs, shows how to respond. It creates the memory root before Claude's first call. Its reply is the usual directory list header followed by exactly one line, which gives the size and path of the empty directory itself.